Project tags in the Claude Enterprise beta pass through three stages. First, an organization owner creates tag keys, the reporting categories such as `cost_code` and `team`, in claude.ai on the tags page at https://claude.ai/admin-settings/tags under **Organization settings**. Second, the organization's own system sets a value for each project through the Admin API, for example `CC-4410`. Third, a report adds up usage and cost by value.